**Shared skills in Claude are view-only**

A shared skill in Claude is a saved workflow that its author has passed to colleagues, and it is view-only for them. Each reviewer who turns it on and types its command, such as `/nda-first-review`, runs the steps the author wrote. Sharing is possible on Team and Enterprise plans, unless skill sharing is off for the organization.